**One organization, many people: how profiles work in Linked billing**

Many products built on Claude Platform already keep a user profile for every person who signs in. Linked billing, a beta feature of the Claude API, lets a customer approve your OAuth app so that requests can be billed to the customer's own Claude organization. The approval creates a connection between that organization and one of your user profiles, and only one profile can link each organization.

That limit matters when several of your per-person profiles belong to people who work for the same customer. Anthropic recommends creating one additional profile that stands for the customer's organization and linking that one.

With both kinds of profile in place, the payer decides which ID goes on a request. A request that the customer pays for carries the ID of the customer's profile. A request that you pay for can go on carrying the person's own profile ID.

To also tell Anthropic which person a customer-paid request comes from, put an opaque ID for that person in `metadata.user_id`. A name, email address, or phone number must never go in that field.

In this Python SDK request, `uprof_01HV9Z` is the linked profile for the customer's organization, and `person_7f3a` is your own opaque ID for one of its employees:

```python
client = anthropic.Anthropic()

message = client.beta.messages.create(
    model="claude-opus-5-6",
    max_tokens=1024,
    messages=[{"role": "user", "content": "Hello, Claude"}],
    betas=["user-profiles-billing-2026-10-01"],
    user_profile_id="uprof_01HV9Z",
    billing_policy={"type": "billing_policy", "bill_to": "user_profile"},
    metadata={"user_id": "person_7f3a"},
)
```

The beta header is present because the request sends `billing_policy`; only such requests need it. Endpoints, parameters, and behavior can change during the beta.